Carta CRM is a plugin listed in the Claude marketplace on claude.com. Its job is to let a person manage the Carta CRM conversationally, meaning that requests are made by talking to Claude in ordinary language. The plugin does this work through the Carta CRM MCP Server, which is the route by which it reaches the Carta CRM and its records.